**Worked example: a Zoom Virtual Agent that does not appear on a web page**

Suppose a developer has embedded Zoom Virtual Agent in a website and nothing shows up. She opens the "Virtual Agent 5-Minute Runbook", found at `skills/virtual-agent/RUNBOOK.md` in the Zoom plugin, which sits in the partner-built folder of Anthropic's GitHub repository anthropics/knowledge-work-plugins. Its five parts are credentials and product access, browser or WebView readiness, lifecycle order, native bridge (Android/iOS), and drift check. She starts with the first three.

Part one sends her to account matters. She confirms that the Virtual Agent license is active, that her campaign or entry ID exists and is published, and that her API key is right. She also checks that the environment, `us01` or `eu01`, is the correct one.

For part two she reads the site's CSP (Content Security Policy) and verifies that it allows the Zoom SDK script, websocket, media and wasm execution. Next she makes sure no blocker or proxy is removing `zcc-sdk.js`. The item about enabling JavaScript is written for WebViews, so it would apply if she later embedded the agent in a mobile app's WebView.

Part three is where she finds a departure from the checklist. Her page calls `open()` immediately after loading the script. The runbook's sequence is to load the SDK script, wait for `zoomCampaignSdk:ready` or `waitForReady()`, register event handlers, and call `open()` / `show()` only once readiness has been reached. She reorders her code to match, then moves on to the remaining parts.